**Where a plugin's command-launched server runs**

Suppose a Claude plugin supplies tools through a server that the app launches by running a command. Those tools reach people in two places: Claude Code, and Cowork sessions running on their own computer. People in chat don't get them, because chat disregards this kind of component. The component is called a local MCP server. An author whose audience includes chat users needs to account for that gap when designing the plugin.